Attorneys' fees and governing law are two checks in the nda-review skill of the commercial-legal plugin in Anthropic's claude-for-legal repository. For fees, Claude is told to look for fee-shifting provisions in the NDA and determine whether they are mutual, one-sided, or prevailing-party, then apply the team's playbook in `~/.claude/plugins/config/claude-for-legal/commercial-legal/CLAUDE.md`. For governing law, the skill points to a specific place in that same file: the `Governing law and venue` entry under `## Playbook`.